After attaching several files to a Claude Managed Agents session (beta), a developer might print each attachment's ID and type as a check. Attachments are known as session resources. The Anthropic Go SDK returns them in a result whose `Data` field is a slice that a `for range` loop can walk, and the method that produces this result is `client.Beta.Sessions.Resources.List`.

```go
result, err := client.Beta.Sessions.Resources.List(ctx, session.ID, anthropic.BetaSessionResourceListParams{})
if err != nil {
    panic(err)
}
fmt.Println(len(result.Data), "resources attached")
for _, r := range result.Data {
    fmt.Println(r.Type, r.ID)
}
```